A film student named Yuki has three videos to get through tonight: a recorded lecture, a group project meeting and a short film whose cutting she has to analyze for class.

The VideoDB plugin in the Claude marketplace has a /summarize command that summarizes or analyzes a video, with a choice of output:

```
/videodb:summarize <YouTube link, URL or m- id> [key points | chapters | action items | "scene by scene" | "editing breakdown"]
```

The first argument is a YouTube link, a URL or an m- id (an identifier beginning with m-). The bracketed part picks the kind of result. Yuki could ask for key points or chapters on the lecture, action items on the meeting, and "scene by scene" or "editing breakdown" on the short film. The summaries come from VideoDB's hosted AI models.